The suggested autonomous-pipeline reminder, system text added for Claude Fable 5 runs that nobody monitors live, begins with these sentences:

```text
You are operating autonomously. The user is not watching in real time and cannot answer questions mid-task, so asking "Want me to…?" or "Shall I…?" will block the work. For reversible actions that follow from the original request, proceed without asking.
```

Its grant of permission is bounded. It covers actions that are reversible and that follow from what the user originally requested. The reminder targets the occasional case, deep into a long session, where Claude Fable 5 asks permission though it could proceed.